**Time limits on code that Claude runs in the sandbox**

Ninety seconds of wall-clock time is the limit for each REPL cell when programmatic tool calling is used with the Claude API code execution tool. That capability needs `code_execution_20260120` or later, and Claude Haiku 4.5 doesn't offer it. The per-cell figure is an addition to the general rule for tool calls, which have a maximum execution time. A call that keeps running beyond that maximum comes back as an error with the code `execution_time_exceeded`.